With a browser tab open on Anthropic's side and a single long identifier pasted into a note, a developer at a bakery chain believes she has what she needs to connect the Azure subscription behind the staff's ingredient-ordering helper. She is one value short.

The connection is a linked cloud account, made in Anthropic's Verification Portal. For Microsoft Azure, the link form asks for two identifiers: the subscription ID and the directory (tenant) ID. She should collect both before clicking **Link account**.

One condition has to be met in Azure first. A Claude model must already be deployed in Microsoft Foundry in that same subscription, so an empty subscription isn't ready to link.

These steps suit the bakery's staff tool. A company whose own customers use Claude through its product on Claude in Microsoft Foundry doesn't link the subscription itself; its Anthropic account team links the Foundry organization instead.